**Turning off auto mode for the Claude Code CLI and VS Code extension**

Admins who don't want Claude making permission decisions for users of the Claude Code CLI or the VS Code extension can switch off auto mode, the permissions mode that does this. The change is made in managed settings with one entry, given by Anthropic on March 24, 2026:

```
"disableAutoMode": "disable"
```

The key is `disableAutoMode`, and the value that turns the mode off is `"disable"`.